**Q: My Rust MCP client printed "declares an output schema but returned no structured content". What triggers that, and are there related failures?**

That message comes from `validate_tool_output` in the Rust client of the Model Context Protocol (MCP) client tutorial. For a non-error result from a tool that declares an `outputSchema`, the method can fail in two ways:

```rust
let Some(structured) = &result.structured_content else {
    bail!("Tool {name} declares an output schema but returned no structured content");
};
if let Err(error) = validator.validate(structured) {
    bail!("Structured content from tool {name} does not match its output schema: {error}");
}
```

You hit the first case: the tool declared a schema, yet `structured_content` was absent from its result. The second case arises when structured content is present but the tool's compiled `jsonschema` validator finds a mismatch. Results with `is_error` set reach neither check.